# "Where do I set the pool size?" A forum thread on self-hosted Managed Agents

**Question.** I am creating a self-hosted environment for Claude Managed Agents with the Python SDK, so that tools run on our own machines. I want four containers on a particular subnet. Which keys go under `config` for that? Also, once the environment exists, does something start running for me?

**Accepted answer.** There are no such keys. `{"type": "self_hosted"}` is the complete config, with no sub-fields for pools, capacity or networking. The number of containers and the subnet they sit on are decisions you carry out in your own infrastructure. The whole creation step, which uses the `client.beta` namespace, is this:

```python
client = anthropic.Anthropic()

environment = client.beta.environments.create(
    name="self-hosted", config={"type": "self_hosted"}
)
```

You end up with an ID shaped like `env_...`. Your session code passes it as `environment_id=env_...`, precisely as it would for an environment of type `cloud`, where Anthropic runs the container.

On your second question: running the worker is your job. Generate an environment key on the environment's page in the Console, then start a worker in one of two ways:

- `EnvironmentWorker.run()` from the SDK, which is the primary path
- `ant beta:worker poll` from the CLI

**Reply from the asker.** So the session side stays unchanged, and the new pieces are the environment, its key and a worker that I operate?

**Follow-up.** Yes. Create the environment, generate the key, run the worker, and point sessions at the `env_...` ID.